A lift-maintenance firm's troubleshooting agent was handed the manual for the wrong elevator model. The developer's workaround is to throw away the whole session and start again. Claude Managed Agents (beta) lets him deal with just the one attachment, known as a session resource. He finds it with ListResources, then uses the single-resource path, where the HTTP method selects the operation:

```
GET    /v1/sessions/{session_id}/resources                 ListResources
GET    /v1/sessions/{session_id}/resources/{resource_id}   GetResource
POST   /v1/sessions/{session_id}/resources/{resource_id}   UpdateResource
DELETE /v1/sessions/{session_id}/resources/{resource_id}   DeleteResource
```

GetResource lets him confirm that he has the right item, and DeleteResource removes it from the session. Changes to a resource use `POST`. Each request carries an API key, `anthropic-version` (for example `2026-10-21`) and `anthropic-beta: managed-agents-2026-04-01`.